Priya maintains a payments repository and wants Claude Code to refuse any command that touches the production migration folder. Her first attempt prints a warning from a script, but the command still runs.

Claude Code hooks are handlers, such as shell scripts, that run automatically at points in a session, and a hook stops an action by exiting with code 2. This works on events that can block: a `PreToolUse` hook that exits 2 blocks the tool call, and a `UserPromptSubmit` hook that exits 2 rejects the prompt.

```bash
echo "Blocked: production migrations are off limits" >&2
exit 2
```

The text written to stderr becomes the message attached to the block. There is one exception: if the hook also printed JSON containing a blocking decision, Claude Code reports that decision's reason in place of the stderr text.